Business-pulse, the one-page snapshot skill in Anthropic's small-business plugin, requires every number to carry a delta, meaning its change against the prior period, wherever one is available. Absolute snapshots are not exempt: cash balance still shows a week-over-week delta. The skill's reasoning is that "A number without a comparison is a missed insight." If no prior-period baseline exists, Claude is instructed to write "(no prior baseline)" instead of leaving the field out.